After a checkout outage, an engineering manager at an online retailer reads an investigation that @Claude ran in Slack. It can't say when the errors began, how large the spike was, or how far it spread. He asks what was missing.

His team uses the `claude-tag-oncall` plugin from `anthropics/claude-tag-plugins` without a monitoring connector, a connection to a tool such as Datadog or Grafana that a workspace admin sets up for Claude. The plugin's README describes that connector as "extremely important, not a nice-to-have". With no connector there is no live metric access at all. An investigation then reads the alert's text instead of the signal itself, and it cannot establish onset, magnitude or scope. The durable fix is for a workspace admin to add the monitoring connector for Claude.